Consider a tool that accepts nothing but an API key and must add an OpenTelemetry destination, set a workspace's External Storage or human review, or send `data_controls` requests in a Claude Console organization. A Console Admin API key won't work, even when **Allow API keys to perform sensitive actions** is on. With that setting on, the tool should be given an organization-scoped personal key or service account key. A tool that can send an access token should send one for these requests.